A brewery's office manager has been asked to announce a second location to local reporters, and he has never written such an announcement. The press release template in the `content-creation` skill, part of Anthropic's marketing plugin in anthropics/knowledge-work-plugins, lists what goes in and in what order. The headline is factual, newsworthy and under 80 characters. A subheadline is optional and adds context. The dateline gives city, state and date. The lead paragraph covers who, what, when, where and why in 2-3 sentences. Body paragraphs then supply supporting details, quotes and context, which is where a remark from the owner belongs. The boilerplate is the standardized description of the company. The release ends with a media contact: a name, an email address and a phone number.